**Decision Guide: Does the BoldTrail Plugin for Claude Fit the Job?**

The BoldTrail plugin lets Claude act in a BoldTrail account. These questions help determine whether it covers a particular need.

**Is there a BoldTrail account?** One is required, and sign-in happens with it. The plugin is aimed at brokers, team leads and real estate agents who use BoldTrail.

**Is the job a single message sent now?** That fits. Claude can send a contact a text or an email, and the message is sent immediately, subject to the user's review and approval.

**Does the message need to go out later?** That does not fit. Scheduling of texts and emails is not currently supported.

**Is it a message to many contacts at once?** Bulk messaging is not available.

**Does the job involve a contact's property search alerts?** That fits. The plugin can review the alerts, enable or disable them, modify them or remove them, and it can supply a link to set up an alert in BoldTrail.

**Is the goal to search property listings directly?** The plugin does not offer property listing search, even though it manages alerts.

**Does a contact need to be deleted, or an account setting changed?** Neither is available. Deleting contacts and BoldTrail account settings both fall outside the plugin.

In short, individual messages and alert management are within reach, while scheduled sends are not currently supported and four functions (contact deletion, bulk messaging, listing search and account settings) are unavailable.